21 CFR 812 is the regulation that the Clinical Trial Protocol skill, in Anthropic's anthropics/healthcare repository, lists for determining a device's SR/NSR status, meaning significant risk or non-significant risk. It appears in the "IDE/Clinical" category of the skill's device resource table, IDE being the regulatory pathway the skill uses for medical devices. The same category includes the FDA's Clinical Trials Overview page, which is listed for trial design guidance.